A freelance copywriter, Siobhán, notices that a client's competitor sells with a story more than a feature list, and she wants to take that story apart. The Narrative Analysis framework in the competitive-brief skill, from the marketing plugin in Anthropic's knowledge-work-plugins repository, identifies each competitor's story arc through four elements.

The Villain is the problem or enemy the company positions against, such as the status quo, legacy tools or complexity. The Hero is whoever stars in the story, which might be the customer, the product or the team. The Transformation is the before and after being promised. The Stakes are what happens if you do not act.

According to the skill, this "reveals positioning strategy and emotional appeals." Siobhán can run `/competitive-brief` with the competitor's name and choose messaging and positioning as the focus area.